Priority Tier on the Claude API targets 99.5 percent uptime and serves requests with prioritized computational resources. The API places Priority Tier requests ahead of all other requests, which helps minimize "server overloaded" errors even during peak times. The tier is part of the legacy service tiers feature and is available only to organizations with an existing capacity commitment, because Anthropic has stopped selling new commitments.